The last unfinished piece of Omar's project, a React Native app in which field technicians show equipment to a remote specialist over video, is the hang-up button. He wonders whether exiting the call is all the button's code has to do.

The Zoom plugin's video-sdk skill describes two closing actions. The Zoom plugin is a partner-built Claude plugin in Anthropic's knowledge-work-plugins repository on GitHub, and the sixth and final step of its recommended flow for React Native Zoom Video SDK integrations is to leave the session and clean up SDK resources. Its call sequence shows the order:

```text
  -> helper operations
  -> leaveSession
  -> cleanup
```

Following that flow, Omar's app calls `leaveSession` first once the technician is finished, and it cleans up the SDK resources afterward.